**`admin.pooled_priority_order` (Claude apps gateway)**

`pooled_priority_order` names the groups whose pooled budgets, the monthly limits shared by a whole group, a Claude apps gateway tries first. It sits in the `admin` block of `gateway.yaml`, requires v2.1.319 or later, and is required with `pooled_conflict_rule: priority_list`. It takes up to 50 group names, each listed once and spelled as the identity provider (IdP) sends it. Without `pooled_conflict_rule: priority_list`, the gateway ignores the list and logs a warning at boot.

```yaml
admin:
  pooled_conflict_rule: priority_list
  pooled_priority_order: [eng-platform, eng-all]
```